**Q: I've been chasing invoices for years, and I assumed the firm reminder sample in the Small Business plugin's invoice-chase skill would list several ways to pay and a couple of escalating dates. Does it?**

No, it uses one of each. The firm reminder example in Anthropic's Small Business plugin says the email works by giving "One clear deadline in the body" and a single call to action, meaning one thing the reader is asked to do. That action is one payment link. In the sample email to a made-up repeat late payer, both appear together: "Please remit payment by May 2. You can pay online here: [Pay Invoice #1038 — USD 450]". May 2 is the only payment deadline given.